**Do I need three separate maps for custom, built-in and MCP tool calls in a Claude Managed Agents session? And which fields matter?**

One map is enough. Anthropic's TypeScript reference custom tool loop puts `agent.custom_tool_use`, `agent.tool_use` and `agent.mcp_tool_use` events into a single `calls` map keyed by event ID, with a union type:

```typescript
type ToolCall =
  | Anthropic.Beta.Sessions.BetaManagedAgentsAgentCustomToolUseEvent
  | Anthropic.Beta.Sessions.BetaManagedAgentsAgentToolUseEvent
  | Anthropic.Beta.Sessions.BetaManagedAgentsAgentMCPToolUseEvent;

const calls = new Map<string, ToolCall>();
```

The loop reads six fields from a stored call. `id` links it to confirmations and results, `type` separates custom calls from the rest, `name` and `input` go to your tool or approval prompt, `evaluated_permission` is the starting state, and `session_thread_id` ties the call to a thread.